`claude-haiku-5-5` is the model ID for Claude Haiku 5.5, the model that gives speed-critical applications the fastest response times while maintaining high intelligence. Picking an appropriate model is among the most direct ways to lower latency, the time spent processing a prompt and generating output. Anthropic's models differ in capabilities and performance characteristics, so the choice on the Claude API should weigh the speed that the use case requires against the output quality that it requires.